Yuki has grouped the Claude API resources for a board-game rules assistant into a reusable Terraform folder. She knows how to send one resource to a second login, but she wants the entire folder to run under it.

That folder is a module, and modules use a different argument. With Anthropic's Terraform provider, a single resource picks an aliased provider block through `provider`, while a module picks one through `providers`, the plural form. Given a block with `alias = "research"`, the module call looks like this:

```hcl
module "research" {
  source    = "./modules/research"
  providers = { anthropic = anthropic.research }
}
```

The mapping hands the aliased `anthropic.research` block to the module. For a complete version of the pattern, including a module that is used twice, the provider's repository (`anthropics/terraform-provider-anthropic`) has the `managed-agents/multiple-identities` example.